"What exactly should I ask our admin for?" A contractor building a reporting tool for a plant nursery marketplace has been told to pull the history of security sign-offs from the company's Claude organization, and has no credential yet.

That history consists of Security posture events: activities in the Activity Feed that record changes to attestations (an organization's recorded value for a security control) on the Security posture page. The request to the admin has three parts. First, the Compliance API must be enabled. Second, the contractor needs a Compliance Access Key that covers this particular organization. Third, the key must carry the `read:compliance_activities` scope or the `read:org_audit` scope; either one is enough. The contractor should also know that changes made while the Compliance API was off are never added to the feed later.